**Two cases that require the check of each tunnel after Archive**

The check of each tunnel sits between archiving a compromised Claude Enterprise MCP tunnel and the rest of the response in two cases:

* An Owner's account could also be compromised. Secure the account before the check.
* A cluster or host could be exposed, and the tunnel's page showed "Use connect tokens for this tunnel" or a **Beta token**.

In the second case, a tunnel on a release before 3.0.0 is handled differently: ask the Anthropic account team for the check, and revoke no certificate until then.